Marta runs a small bakery and has connected her ledger, PayPal and HubSpot to Claude. She wants one overview of the business and wonders how Claude knows where each number lives, and whether it will fetch them one service at a time.

The business-pulse skill in Anthropic's Small Business plugin, kept in the GitHub repository anthropics/knowledge-work-plugins, settles both questions in a reference file named data_sources.md. That file gives an exact mapping from each part of the pulse, such as Cash & Finance, Revenue & Sales and Pipeline, to the MCP tool (the call on a connected service) that produces it. Its instruction on timing is direct: "Dispatch all calls in a single parallel batch — do not pull serially." For Marta, the skill tells Claude to send the ledger, PayPal and HubSpot calls together rather than one after another.